**Briefing: expiring credentials in the grant-rfp-writer organization profile**

*Subject.* The grant-rfp-writer skill, part of Anthropic's Small Business plugin, keeps an organization profile that describes the applicant for grants and bids. Some fields in that profile expire, and the skill warns that they will silently disqualify a submission if nobody watches them.

*What expires, according to the skill.*

- SAM.gov registration renews annually, and lapses are common.
- State charity registrations are annual and are handled per state.
- Insurance certificates are annual.
- The audit that matters is the most recent one, and funders check its date.
- Among certifications, 8(a) has a nine-year term and HUBZone requires recertification.

*Why the registrations matter.* Two of these items sit in the identity and registration part of the profile. The skill tracks SAM.gov status and expiry because an expired registration is an instant disqualification. It tracks state charity registration because most states require it before an organization solicits funds. The same part of the profile holds the legal name and entity type, on which eligibility constantly turns, and the EIN, which nearly every application requires. It also holds the UEI (Unique Entity ID), mandatory for federal awards, the CAGE code for federal contracting, and the 501(c)(3) determination letter that is attached to nearly every foundation application.

*Action.* The skill says to put each expiry on the calendar with at least 60 days of lead time. That instruction covers registrations, insurance, the audit and certifications. Its stated warning is that an expired SAM registration discovered on submission day has ended bids that would otherwise have won.